`find-duplicates` is a skill included in Contact Manager for GoHighLevel, MakeBox AI's plugin for Claude. It does four things: it finds duplicate GoHighLevel contacts, explains why they look like the same person, suggests which one to keep, and tags the others. The tagging happens after approval. Its description says to use it when someone asks about duplicates or doubles.